An unwired mechanism is a tool, memory store or instruction file whose presence makes almost no difference to an eval's score. You detect one by running the eval for your Claude API application with the mechanism enabled and again with it disabled. When the score barely moves either way, the eval is not measuring that lever. This matters before a hillclimb (repeated rounds of changes guided by the eval score), since the planned edits target something the score does not reflect.